**Q: Am I right that the Statsig connector for Claude reaches past flags and experiments, into things like segments and dashboards?**

Yes, that's correct. Beyond feature flags, experiments, dynamic configs, and metrics, the Statsig connector for Claude lets you discover additional supported operations for dashboards, layers, segments, Parameter Stores, and other Statsig products. The word "supported" matters here: you find out which operations the connector offers for those products by discovering them. The tools available to you also depend on your access and on how the Statsig project is configured.